**The `sources` object in a Get Slack Workspace response**

`sources` is an object in the response of Get Slack Workspace (`GET /v1/organizations/claude_tag/slack_workspaces/{id}`), a beta Claude API endpoint for Claude Tag. It names the settings level that each value comes from. The optional query parameter `include_inherited` switches the `settings` object between what the workspace stores and what applies in it, and `sources` does its job in both modes.